**Q: This is my first RNA-seq analysis with nf-core, and only a small share of my reads lined up with the genome. Where do I start looking?**

That symptom is a low alignment rate, and the troubleshooting reference in the nextflow-development skill of Anthropic's bio-research plugin (knowledge-work-plugins repository) suggests three things for it. Verify that the genome you selected matches the species your samples came from. Check FastQC for adapter contamination. Try a different aligner as well, and for this the reference names HISAT2 through the following option:

```bash
--aligner hisat2
```

The first two suggestions are checks on the inputs, while the third changes how the nf-core RNA-seq pipeline is run.